**Q: My cookbook notebook runs cleanly from top to bottom. Does the cookbook-audit skill ask for anything beyond working code?**

It does. The checklist in the cookbook-audit skill, part of the anthropics/claude-cookbooks repository, has a Content Quality group that concerns what the notebook teaches. A cookbook should:

- explain why its approaches work
- discuss when to use the approach
- mention limitations and considerations
- provide transferable knowledge
- select an appropriate model

Being executable without modification, apart from API keys, is a separate item that sits under Technical Requirements. A notebook that runs correctly but never says when its approach fits or where its limits lie would miss those Content Quality items.